Before the autumn season, a corn-maze operator's developer wants firmer guarantees for a ticketing assistant that calls tools on an on-site Model Context Protocol (MCP) server. His idea is to swap `claude-sonnet-5-6` for the older `claude-sonnet-4-6`, guessing that the private connection might be more settled there.

The swap would not change the status. The connection is an MCP tunnel on Claude Platform, and MCP tunnels are in research preview on every model, whether used from the Messages API or Claude Managed Agents. Both `claude-sonnet-5-6` and `claude-sonnet-4-6` are supported, under the same terms.

Those terms are that the feature comes as-is, without any uptime, support or continuity commitment. It depends on Cloudflare, a third-party network provider that makes no availability commitment for the underlying transport, and Anthropic may modify or discontinue it at any time. His season plan has to account for that whichever model he picks.